To have each new skill or plugin upload and edit checked automatically for malicious content, at no added charge, a Claude Enterprise organization needs one setting switched on. It is already on by default if the organization had made no choice about it before October 2, 2026. Otherwise, Owners and Primary Owners find it on the "Policy" tab of Organization settings > Plugins & skills, at claude.ai/admin-settings/skills. The setting is labeled **Skill and plugin security scanning**, and it enables skill and plugin scanning.